**The AEO & AI Overview Optimizer plugin: scope and design**

AEO & AI Overview Optimizer is a plugin from Automations.app that appears in the Claude plugin marketplace. It bundles 16 Agent Skills for AEO and Google AI Overviews, and its listing describes them as evidence-based.

The listing names nine areas that the skills cover:

1. Diagnosing visibility
2. Answer-first content
3. Original proof
4. Attribution
5. Inclusion and preview controls
6. Search Console AI reporting
7. Query groups
8. Analytics
9. Editorial experiments

On how the plugin operates, the listing states: "Written guidance only; no built-in network client or telemetry." By Automations.app's account, then, the plugin consists of written guidance, and it ships with neither its own network client nor telemetry.

The first area on the list, diagnosis, is the subject of a skill named `aio-diagnosis-triage`. It starts from one specific AEO or Google AI Overview visibility problem and prioritizes it as one of five kinds of investigation: eligibility, relevance, accuracy, measurement or business outcome. The listing sets this approach against a different one, guessing at ranking fixes, which the skill is meant to replace. A site owner who brings a visibility complaint to `aio-diagnosis-triage` is therefore deciding what sort of investigation the complaint calls for.